A message's `content` takes two shapes in Anthropic's Claude Messages API tool loop example, an exchange where Claude calls a weather tool before answering. The user's question uses a plain string. The other messages use an array of blocks, each with a `type` of `thinking`, `tool_use`, `tool_result` or `text`.

```json
{ "role": "user", "content": "What should I pack for Lands End today?" }
```

```json
{ "role": "assistant", "content": [{ "type": "text", "text": "Bring a windbreaker, sunglasses, and water." }] }
```